Someone on a product team recommends a ready-made workflow to a cautious project manager. Before turning it on in Claude, he wants to read what it actually tells Claude to do. He also has an older workflow of his own whose steps no longer match how the team operates.

Two features of Claude skills, which are repeatable workflows taught to Claude, cover these needs. Skill previews, announced as new on December 18, 2025, show a skill's full contents, so he can understand exactly what the recommended one does before enabling it. For his outdated skill, he does not have to start again from nothing, because Claude can help edit existing skills. He can read the first through its preview and revise the second with Claude's help.